Clinical data abstraction from a patient's medical record is the job of a hybrid intelligence AI system described by one customer on the Claude healthcare page. By his account, what unlocked the system was running Anthropic models through Amazon Bedrock, a route that let the newest models be deployed quickly and securely. The system belongs to Carta Healthcare, and the account is from Andrew Crowder, its VP of Engineering.